# The MCP server allowlist in Claude Code

Claude Code connects to external tools through MCP servers, and the `allowedMcpServers` setting decides which of the servers that users add are permitted. A server that matches none of the entries is blocked. The check covers servers that come from plugins and servers that a user passes with the `--mcp-config` flag. A few kinds of server bypass the allowlist, among them the entries in `managedMcpServers`.

## The three kinds of entry

The value is an array of objects, and every object holds exactly one key:

| Key | Value |
| :- | :- |
| `serverName` | A string made only of letters, numbers, hyphens and underscores |
| `serverCommand` | An array holding the command and its arguments, matched exactly |
| `serverUrl` | A URL pattern, where `*` is a wildcard |

## How entries affect each other

Adding a command or URL entry tightens the rules for a whole class of server. As soon as one `serverCommand` entry is present, every stdio server has to match a `serverCommand` entry, so a matching name is no longer enough for it. Likewise, one `serverUrl` entry means every remote server has to match a `serverUrl` entry.

## Unset versus empty

An absent setting and an empty array are very different. By default `allowedMcpServers` is unset, which leaves blocking to the `deniedMcpServers` denylist and to other MCP restrictions. When the merged allowlist, meaning the entries combined from the settings files that apply, comes out empty, Claude Code blocks every server that users add.